**An async call that is unfinished when compaction happens**

An async tool call may not have ended by the time a conversation is compacted at a token threshold in the Claude Messages API. For an application that has been using a message thread, this changes how the conversation is sent. A call still running at the `compaction` block means the conversation should go out with no `thread` parameter instead of on a message thread.